**`permissions.allow` for connector tools in Auto mode**

A `permissions.allow` rule in Claude Code managed settings lets Claude run a connector tool without safety classifier review. In Auto mode in the Claude tab of Claude Desktop on 3P, the classifier otherwise reviews, and can block, calls to a tool whose `toolPolicy` in `managedMcpServers` is `"allow"`. Add the rule beside any `autoMode` block:

```json
{
  "parentSettingsBehavior": "merge",
  "permissions": {
    "allow": ["mcp__tickets__create_ticket"]
  }
}
```

The review is skipped whatever the call's arguments, even if the server marks the tool as destructive. List only tools that you would let run unattended, and leave destructive ones out.